`scheduler.sandbox_claim: tool_call` delays sandbox startup on a self-hosted Claude Managed Agents server. A worker can start the session's sandbox only at the first tool call that needs it, so a session with no such call uses no sandbox. The other value, `immediate`, is the default. It allows a worker to start the sandbox as soon as the session is created, which keeps the wait for the first tool call shortest. The environment variable is `CMA_SCHEDULER__SANDBOX_CLAIM`.